**How do I know whether prompt caching is still working after I change my Claude API agent?**

Track the cache hit rate, both while you optimize costs and afterward, so that a cache-breaking change gets noticed. The Claude Console shows the split between cache read and cache write tokens. You can also log two usage fields from every response and watch their ratio. In the Python SDK:

```python
r = client.messages.create(
    model=MODEL,
    max_tokens=512,
    system=SYSTEM_PROMPT,
    messages=messages,
    cache_control={"type": "ephemeral"},
)
print(r.usage.cache_read_input_tokens, r.usage.cache_creation_input_tokens)
```

The first field counts tokens read from the cache and the second counts tokens written to it. Repeated writes with zero reads typically mean something in the prefix changes on each call.